Looking for a `.properties()` or `.required()` method on the schema builder, a Java developer at a landscaping firm gets stuck. Her quoting tool needs Claude to pull job details from homeowner messages in a layout that the tool assembles at runtime.

Structured outputs suit the job, since Claude's response follows the JSON schema in the request. The Claude Java SDK's raw-schema approach adds every keyword the same way: `putAdditionalProperty(name, JsonValue.from(value))` on `JsonOutputFormat.Schema.builder()`. `JsonValue` lives in `com.anthropic.core`.

```java
import com.anthropic.core.JsonValue;
import com.anthropic.models.messages.JsonOutputFormat;

Map<String, Object> properties = new LinkedHashMap<>();
properties.put("service", Map.of("type", "string"));
properties.put("recurring", Map.of("type", "boolean"));

JsonOutputFormat.Schema schema = JsonOutputFormat.Schema.builder()
    .putAdditionalProperty("type", JsonValue.from("object"))
    .putAdditionalProperty("properties", JsonValue.from(properties))
    .putAdditionalProperty("required", JsonValue.from(List.of("service", "recurring")))
    .putAdditionalProperty("additionalProperties", JsonValue.from(false))
    .build();
```

As in Anthropic's example, `"properties"` receives a `LinkedHashMap<String, Object>` of small `Map.of` entries, `"required"` a `List.of(...)`, and `"additionalProperties"` the value `false`, which every object in the schema needs.